**Q: I'm new to the Compliance API. What is `safeguards_storage` telling me in a Workspace Policy update?**

It describes the storage rule for safeguards data. On an `org_workspace_policy_updated` activity from `GET /v1/compliance/activities`, `safeguards_storage` says whether a Workspace that retains inference data must keep its safeguards data in External Storage after the update, and which storage it may use.

Check its `type`:

- `optional` means a Workspace does not have to use External Storage for safeguards data.
- `required_any` means a Workspace that retains inference data must use External Storage, with any storage allowed.
- `required_specific` means it must use listed External Storage, or storage bound to its user profile.

The field is included only when the organization is enabled for it, and its value can be null.